A downstream filter can sort review findings when each one arrives with an estimated severity and a confidence level. It cannot recover a real bug that the reviewer dropped without saying so. Both points are written into the coverage prompt recommended for code review with Claude Opus 4.8, which ends:

```text
Your goal here is coverage: it is better to surface a finding that later gets filtered out than to silently drop a real bug. For each finding, include your confidence level and an estimated severity so a downstream filter can rank them.
```